Did the bucket fail a check, or did Anthropic turn down its identifying details? Both outcomes give a 400 when you activate External Storage, a customer-owned bucket for Enterprise Frontier Safeguards (beta), through the Admin API. A refused Google Cloud Storage region, project number, or bucket name arrives with no error code and a `message` containing instructions; so does a refused AWS account ID, bucket name, or region for Amazon S3. A failed check instead comes with its problems in `error.details.failed_checks` and with `error.details.error_code` equal to `storage_verification_failed`.